**Reading a path in a "Claude Code not found" message**

An error text such as `Claude Code not found at: /your/configured/path` shows the location that the application itself configured for the Claude Code CLI. The Python Claude Agent SDK includes the path in its `CLINotFoundError` when that configured file is missing. Look at the printed path, make sure something is actually there, and verify that the file is the `claude` executable. The value comes from the `cli_path` option:

```python
ClaudeAgentOptions(cli_path=...)
```